Connectors from claude.ai that Claude Code fetches on its own expose their tools under MCP-style names with an extra marker in them. Where an ordinary MCP tool is named `mcp__<server>__<tool>`, these connector tools have `claude_ai_` placed directly before the server name. When you read such a tool's name or write a Claude Code permission rule for it, the pattern is `mcp__claude_ai_<server>__<tool>`.